**Every example I find uses the `bedrock-mantle` client. What's the equivalent called for `bedrock-runtime`, and do I need another package? We have PHP, Ruby and Rust code.**

You don't need another package. The client for Claude on Amazon Bedrock (`bedrock-runtime`) ships in the same SDK package for Amazon Bedrock as the `bedrock-mantle` client. Its latest version takes a user profile ID, the value that attributes a request to an end customer, in the same way.

The client is called `AnthropicBedrock`, with these language-specific names:

- PHP: `Bedrock\Client`
- Ruby: `Anthropic::BedrockClient`
- Rust: `bedrock::Client`
- C#: `AnthropicBedrockClient`
- Go: `bedrock.WithLoadDefaultConfig()`
- Java: `BedrockBackend`

An earlier version won't attribute requests unless you add the ID yourself. Check which models need an earlier SDK version before you upgrade.